An IT administrator at a regional grocery chain has just been asked to hook the data team's observability platform up to Claude. His first worry is basic: how to check that the link works before anyone relies on it.

The platform is Monte Carlo, and the tool list for the Monte Carlo MCP server in the Claude marketplace includes testConnection, whose name matches his concern. Three other general tools close out the same list: getDomains, getUser and getCurrentTime, named for retrieving domains, user information and the current time. These four sit alongside the server's tools for alerts, tables, lineage, monitors and use cases. According to the listing, the server gives Claude direct access to the data & AI observability platform. He starts from the "Add to Claude" link at claude.com/marketplace/plugins/monte-carlo.